**Could a command that Claude requests inherit my Anthropic credentials from the process that runs it?**

It could if you leave them in the shell's environment, so strip them at launch. With the Claude API's bash tool, your application starts the shell that runs Claude's commands. Anthropic's Python example launches bash through `/usr/bin/env`, passing one `-u` flag for each of three variables: `ANTHROPIC_API_KEY`, `ANTHROPIC_AUTH_TOKEN` and `ANTHROPIC_IDENTITY_TOKEN`.

```python
import subprocess

keys = ["ANTHROPIC_API_KEY", "ANTHROPIC_AUTH_TOKEN", "ANTHROPIC_IDENTITY_TOKEN"]
unset = [arg for key in keys for arg in ("-u", key)]
process = subprocess.Popen(
    ["/usr/bin/env", *unset, "/bin/bash"],
    stdin=subprocess.PIPE,
    stdout=subprocess.PIPE,
    stderr=subprocess.STDOUT,
    start_new_session=True,
    text=True,
)
```

The commands then run without inheriting the key or the tokens. This step handles those three variables, while the real security control is still running the session in a container or a virtual machine.